A real-estate listings portal runs its PHP backend on AWS, with AWS credentials already present in each server's environment. The developer wants Claude to write property summaries through Amazon Bedrock using those credentials.

The Anthropic PHP SDK provides `MantleClient`, its client for the Messages-API Bedrock endpoint. It reads AWS credentials from the environment, and that requires one more Composer package:

```bash
composer require aws/aws-sdk-php
```

The client is then constructed with an AWS region, passed as the named argument `awsRegion`:

```php
use Anthropic\Bedrock\MantleClient;

$client = new MantleClient(awsRegion: 'us-east-1');
```

No credentials appear in the constructor call, since they come from the environment. When the portal sends its requests, the model ID carries Bedrock's `anthropic.` prefix, as in `model: 'anthropic.claude-opus-5-5'` for Claude Opus 5.5.